Tomás, a graduate student, has been asked by his lab to let colleagues pull experiment records from a database by asking plain questions. He wants a worked example to learn from instead of scattered forum posts.

The Claude Cookbook has one: "Text to SQL with Claude," written by Mahesh Murag and published on September 23, 2024. It shows how to convert natural language queries into SQL with three techniques. RAG (Retrieval Augmented Generation) handles more complex database systems. Chain-of-thought prompting is one of its ways of refining the prompt. Self-improvement iterates on the queries that Claude produces. The guide is written in Python, practices on a test SQLite database, and sets its model to `claude-sonnet-5-5`. By the end, Tomás should have a framework that he can apply to his lab's own project.